**Model IDs for keep-tail compaction**

Supported model IDs for keep-tail compaction, the Claude Platform beta (header `compact-2026-09-04`) that summarizes older turns and keeps recent ones verbatim, are grouped here by family:

- Fable: `claude-fable-5`, `claude-fable-5-1`, `claude-fable-5-2`
- Mythos: `claude-mythos-preview`, `claude-mythos-5`, `claude-mythos-5-1`, `claude-mythos-5-2`
- Opus: `claude-opus-4-6`, `claude-opus-4-7`, `claude-opus-4-8`, `claude-opus-5`, `claude-opus-5-5`, `claude-opus-5-6`
- Sonnet: `claude-sonnet-4-6`, `claude-sonnet-5`, `claude-sonnet-5-5`, `claude-sonnet-5-6`
- Haiku: `claude-haiku-5-5`

The Claude API offers all of them, while Amazon Bedrock offers a smaller set.